**Q: We're retiring an old Mac app that called Claude with App Attest. Where's the off switch? I can't remember which workspace it was in.**

Go to the App integrations page in the Claude Console, at `platform.claude.com/keys/app-integrations`. You don't need to remember the workspace: the list spans every workspace in your organization, and the **Workspace** column shows where each integration (an app's App Attest registration) belongs. The **Workspace** filter narrows the list to one workspace.

At the end of the integration's row, open the **More actions** menu (three dots), select **Revoke**, and confirm. Revocation is permanent and covers all of the integration's bundle IDs, so check that you have the right row first.